**Short remarks between tool calls show up, longer ones vanish**

*Odd one on `claude-opus-5-6`. A quick "Checking the file now" reaches my log, but I never see the fuller status notes I expected between tools. Is my parser dropping them?*

Most likely your parser is fine, because this matches the default on Claude Opus 5.6. Text between tool calls is split by length. Anything brief remains in `text` blocks, which is why the one-liners reach you. Text that runs past a sentence or two counts as a progress update, and progress updates are hidden along with the model's reasoning, because `thinking` blocks are empty by default.

To get summaries, set the `display` field of the `thinking` parameter. `"summarized"` covers updates and reasoning together. `"updates"` (beta, with the `thinking-display-updates-2026-08-18` header) covers updates alone.